Tool definitions and execution results that pass between the Claude Messages API and a remote Model Context Protocol (MCP) server are kept under Anthropic's standard retention policy. This holds when a call to `/v1/messages` carries the `mcp_servers` field. Such a call is eligible neither for zero data retention (ZDR) nor for HIPAA. The field is what marks a request as using the MCP connector, which is in beta.